Apps made with Install as app, the beta feature that installs Claude artifacts on a computer, open from several places. On macOS, they are in the Claude Apps folder inside the Applications folder in the home folder, in Spotlight, and in the Apps launcher. Right-clicking an icon and selecting Options > Keep in Dock keeps it in the Dock. On Windows, they open from the Start menu's Claude Apps folder or the desktop shortcut. Inside Claude Desktop, select "Open installed app" on the artifact, or go to File > Apps, select the app, and select "Open." On Windows, File is under the menu button (☰).